Whether an employee resigned or was terminated often changes when final pay is due, and states differ widely on that timing, with waiting-time or late-pay penalties possible. Payout of accrued paid time off is likewise a jurisdiction-by-jurisdiction question, and it can interact with a policy that caps accrual or a use-it-or-lose-it policy. These points come from the `termination-review` skill of the employment-legal plugin in Anthropic's claude-for-legal repository, which directs Claude to look up the operative rules for the employee's jurisdiction.